**The one DELETE call among the Claude API's Federation endpoints**

Among the Claude API's Federation endpoints, which manage workload identity federation, exactly one uses `DELETE`; the rest use `GET` or `POST`. That call takes a workspace off a federation rule: `DELETE /v1/organizations/federation_rules/{federation_rule_id}/workspaces/{workspace_id}`. Like its neighbors, it needs an `org:admin` OAuth access token and refuses Admin API keys. The endpoint's name is Remove Federation Rule Workspace.